If an agent in Claude Managed Agents tries to call a tool that the session has not enabled, the server refuses the call outright and no permission policy gets evaluated. With no policy involved, the tool-use event has none to name. It therefore shows `"deny"` in `evaluated_permission`, the field holding the outcome of the permission check, and leaves out the `evaluation` object that most tool-use events carry.